# Case study: auditing a web app's screens and code with Claude Opus 5.6

A front-end team wanted an agent to compare screenshots of its app with the component code, then spend several hours refactoring the mismatches. Nobody had a model preference, so they began with Claude Opus 5.6 (`claude-opus-5-6`), the starting point for most workloads. It is built for long-running agentic coding and knowledge work, and both vision-heavy workflows and large-scale refactoring are among its typical uses, along with computer use and complex systems engineering.

**Inputs and outputs.** The model accepts text and images but answers only in text. The team therefore asked for written findings and code changes, and dropped the idea of receiving marked-up screenshots.

**Fit.** The code came to 1.5 million characters. On the current tokenizer, introduced with Claude Opus 4.7, 1M tokens holds roughly 2.5M Unicode characters or 555k words, which put the code near 600k tokens, inside the 1M-token context window. An older rule of about 750k words per 1M tokens applies only to models before that tokenizer. Each response on the synchronous Messages API could run up to 128K tokens.

**Thinking.** There was nothing to switch on. Adaptive thinking is always on in Claude Opus 5.6, meaning that the model chooses how much to think, steered by the effort parameter. The team left effort unset, so the Claude API used `medium`.

**Speed.** Claude Opus 5.6 is rated moderate for comparative latency, as is Claude Fable 5.2, while Claude Sonnet 5.6 is fast and Claude Haiku 5.5 fastest. The ratings rank the current lineup only. Real response time varies with prompt length, output length and thinking effort, and this job's prompts were long.